**`ANTHROPIC_GOOGLE_CLOUD_PROJECT`**

`ANTHROPIC_GOOGLE_CLOUD_PROJECT` is the first environment variable that the beta SDK clients for Claude Models on Google Cloud (Anthropic managed) read to find the Google Cloud project ID. `GOOGLE_CLOUD_PROJECT` comes second. When both are unset, the client falls back to Application Default Credentials, the mechanism through which it gets its Google access token, and uses the project they report. That fallback works only when the credential type carries a project.

```bash
export ANTHROPIC_GOOGLE_CLOUD_PROJECT="my-project"
```